**Subtracting five points from every row**

Knowing that public benchmark tasks can end up in training data, the author of a spreadsheet add-in invents a correction. He deducts the same five points from every Claude score in Anthropic's "Optimizing for cost and intelligence" guide and assumes that the ranking still holds.

A flat deduction does not match how the effect works. If models saw public tasks during training, that exposure can raise scores and change costs, and it can do so by different amounts for different Claude models and settings. One configuration may be affected more than the one beside it, and the cost column can shift along with the score column.

The reliable step is to treat the published comparisons as a guide. He shortlists a few combinations of model and effort level, runs each on real add-in requests, and compares cost per completed task.